A lawyer who handles AI questions for a media company wants tickets involving machine learning to stand out from the rest, so that she sees them before anyone begins the ordinary pre-release legal check.

The launch-watcher agent in the product-legal plugin of Anthropic's claude-for-legal repository is told to mark such tickets. When a Jira or Linear ticket matches one of its AI governance triggers, which are keywords such as "LLM", "machine learning", "recommendation" or an AI vendor's name, the agent should attach this flag:

```
⚠️ AI component detected — needs AI governance triage before launch review.
```

The wording sets an order of work: AI governance triage comes first and launch review follows. The agent only raises the flag, and a human does the review.